Receiving recording events comes first when adding local recording to a Zoom Meeting SDK app on Windows, as the partner-built Zoom plugin's guide orders the work. The app writes a listener class derived from `ZOOMSDK::IMeetingRecordingCtrlEvent` and overrides its virtual callbacks, cloud recording and smart recording ones among them. A few overrides in the example do nothing, such as the one below. The example names this listener `MeetingRecordingCtrlEventListener`.

```cpp
void MeetingRecordingCtrlEventListener::onSmartRecordingEnableActionCallback(
    ISmartRecordingEnableActionHandler* handler
) {
    // Smart recording enable action
}
```